**Q: My team is curious about the WisdomAI plugin, but I figured it only handles one-off lookups of a number. Is that all you can do with it in Claude?**

No. WisdomAI's Claude marketplace listing gives five uses, and asking a single question is only the first:

- Asking questions of governed business data.
- Following up in the same line of analysis.
- Investigating an open-ended question end to end.
- Tracing an answer to its definitions and sources.
- Seeing what data and metrics are available to you.

For a follow-up, the listing's example is "Break that down by segment and show the last 4 quarters". For an open-ended investigation, it offers "We missed plan in EMEA last quarter. What drove it, which segments and accounts moved most, and what should we watch going into Q4?"